**A Claude Code command hook runs from an unexpected directory**

A debug log warning that names a fallback directory means the session's current directory no longer exists, perhaps because a temp directory or worktree was removed from another shell. Claude Code tries four locations in order and uses the first one available: session start directory, project root, home directory, system temp directory. This fallback is for command hooks. Normally, handlers inherit Claude Code's environment and run in the current directory.